# Four things to read while deploying a corrected MCP tunnel domain or ID

Several steps in a Claude Enterprise MCP tunnel correction depend on what a command or page shows. Each entry states which installs it covers. Research preview tunnels follow this procedure only on release 3.0.0 or later.

## Names in the certificate
*Docker Compose, your own server certificate.* Run this on every host, alongside the regular certificate check:

```bash
sudo openssl x509 -in data/tls.crt -noout -ext subjectAltName
```

The output lists the names in that host's certificate. Compare them with the correct domain; a failed check means renewing the certificate.

## The last line of the setup log
*Docker Compose, certificate issued by setup.* A good run finishes with `init completed successfully`. Setup puts its certificate authority (CA) and the proxy's server certificate in `data/`, and a CA that is already there stays.

## The gateway pod list
*Helm, certificate issued by setup.*

```bash
kubectl -n mcp-tunnel get pods -l app.kubernetes.io/component=gateway
```

Look for the word `Terminating`. When it is absent, setup has passed and any rollout has ended, run `kubectl -n mcp-tunnel rollout restart deployment/mcp-tunnel`. The restart is needed because the Helm upgrade may leave the existing pods in place. Use your own install name if it isn't `mcp-tunnel`.

## The Certificates list in claude.ai
*Either platform, certificate issued by setup.* An Owner opens the correct tunnel's page and looks for this install's CA fingerprint under **Certificates**. If it appears as revoked, replace the CA that setup created without delay. Write down the old fingerprint: the cleanup uses it when you compare fingerprints across installs and when the Owner revokes credentials on the wrong tunnel.